A hackathon team has two days to build a trivia-quiz generator and has stalled on authentication. A teammate showed them a cURL request that creates an agent session with an access token from `ANTHROPIC_AUTH_TOKEN`, and they assume they must configure identity federation before making a single call. All they hold is an API key from the quickstart.

That key is enough. For Claude Managed Agents (beta) session requests, the Claude API accepts other credentials besides a federated access token, and an API key is one of them.

Workload Identity Federation remains an option. It exchanges a workload's identity token for an access token under the default `workspace:developer` scope. If the team later runs sessions in self-hosted sandboxes, the API key should never be forwarded into a sandbox, because the agent's commands can read the worker's environment variables.